# Decision guide: where does it go in a Claude Code plugin?

A Claude Code plugin is a directory that bundles custom functionality, and the Claude Agent SDK can load it by its local path. Each kind of component has a designated location inside the plugin root, so the question to ask is what you want to add.

**A capability that Claude can pick up by itself, or that you call by name.** This is a skill, and it belongs in `skills/`. Claude invokes such a skill autonomously when it is relevant. Your code can invoke it directly by sending `/plugin-name:skill-name` as the prompt, for example `/my-plugin:greet`.

**A skill that already exists as one Markdown file.** The `commands/` directory holds skills in that flat form, as in `commands/custom-cmd.md`. Claude Code supports this location as well as `skills/`, so an existing plugin that uses it is still valid. A new plugin should use `skills/`.

**A specialized subagent for a particular task.** Put a Markdown file in `agents/`, such as `agents/specialist.md`.

**A handler that reacts to tool use or other events.** These are hooks, and they are defined in `hooks/hooks.json`.

**An external tool integration.** Model Context Protocol (MCP) server definitions go in `.mcp.json`, a file placed directly in the plugin root rather than in a subfolder.

**The plugin's manifest.** Its place is `.claude-plugin/plugin.json`. Plugins typically have one, yet it may be left out, in which case Claude Code discovers the components from the layout described above.